Which agents get to use a stored MCP token once a session involves more than one agent? In the Claude Managed Agents beta, the answer is any agent that declares the matching MCP server in its own definition: that agent signs in to the server with the token. The credentials come from the vaults (per-user credential collections) passed in `vault_ids`, and their reach is not limited to a single thread. In a multiagent session, vault credentials cover every thread.